# Troubleshooting: four errors when Claude apps gateway first deploys on Google Cloud

These entries apply to the example deployment of Claude apps gateway, the service that signs in Claude Code users, keeps its store in Cloud SQL for PostgreSQL, and forwards model requests to Google Cloud's Agent Platform.

**At deploy: `Container manifest type … must support amd64/linux`.** Either the image was built on a non-amd64 host, or buildx emitted an OCI image index. Rebuild with `--platform=linux/amd64 --provenance=false`.

**At boot on Cloud Run: the gateway exits with a Postgres connection timeout.** Two causes are possible. The service may not be attached to the VPC, or Cloud SQL may have no private IP on that VPC. Pass `--network` and `--subnet` at deploy to get Direct VPC egress, which lets the service reach the database's private IP directly. Create the Cloud SQL instance with `--no-assign-ip` and a `--network` that names the same VPC.

**At the front door: Cloud Run returns `403 Forbidden` before reaching the container.** The invoker IAM check remains enabled, and gateway clients carry no GCP token. Redeploy with `--no-invoker-iam-check`, or use `--allow-unauthenticated` to give `allUsers` the `run.invoker` role. In both cases `--ingress` must stay set to restrict the service to the corporate network.

**Upstream: Agent Platform requests return `403 PERMISSION_DENIED`.** This 403 differs from the previous one because it answers requests sent to Agent Platform. The runtime may not be using the `claude-gateway` service account, or the model may not be enabled in Model Garden for the project. Set the account on Cloud Run as shown below, or bind Workload Identity on GKE, and enable each Claude model in Model Garden.

```bash
--service-account="claude-gateway@${PROJECT_ID}.iam.gserviceaccount.com"
```